**Does code from the `/claude-api` skill handle structured output that doesn't fit my schema?**

*I'm generating an integration for Sonnet 5.6 in Claude Code and figured I'd have to ask for retry logic separately.*

Claude Code 2.1.359, released January 5, 2027, covered that case. It improved the structured outputs guidance in the `/claude-api` skill, so that code for Opus 5.6 and Sonnet 5.6 retries when the output doesn't match the schema. Sonnet 5.6 is one of the two models named, so your integration qualifies. The change named only Opus 5.6 and Sonnet 5.6. Run `claude --version` to confirm that your installation isn't older than 2.1.359.